The job-post-builder skill is part of Anthropic's small-business plugin, which lives in the GitHub repository anthropics/knowledge-work-plugins. Among the skill's reference files is gotchas.md, a list of five pitfalls for Claude to avoid. They are DocuSign login state, missing candidate details before entering the browser, re-asking for context the user already provided, silently expanding the user's existing format, and inventing compensation figures. Each entry pairs a bad behavior with a good one and explains why the difference matters.